The capacity limits of Claude Mythos 5.1 (`claude-mythos-5-1`) are 1M tokens for the context window and 128K tokens for maximum output. The 128K figure is the limit on the synchronous Messages API. As for modalities, the model reads two kinds of input, text and images, and writes one kind of output, text. Use of the model is limited to organizations verified through Anthropic's verification programs.